Home buyers paste a listing into a real-estate assistant, and its Claude API agent looks up transit times, school distances and past sale prices one after another. A custom tool that assembles a neighborhood video takes minutes. Most of the wait falls between model calls.

The levers for slow tools apply here. The three lookups are independent and read-only, so they can run concurrently, each starting as its tool call finishes streaming. Repeated lookups can be cached, and timeouts added. The video tool suits async tools, which are meant for a custom tool that takes minutes; with async tools, tool output must be handled safely.

Some tools call for skipping these levers or for care. Booking a viewing has side effects and has to follow the availability check in order. The mortgage calculator returns almost instantly, and near-instant tools are a case to skip.